Curators at a science museum use an exhibit-research assistant built on Claude Managed Agents. They ask for a caption that changes as the agent reasons, and the developer searches the agent's configuration for somewhere to switch it on. No such setting turns up.

What the curators describe resembles thinking titles, the beta feature that streams short status lines while Claude thinks. Managed Agents does not offer it. Titles are requested by setting `thinking.display` to `"titles"`, and an agent has no `thinking` field, so there is no display setting to change.

To follow an agent's progress, the developer uses Managed Agents session events instead. Thinking titles exist only on the Messages API, where a streamed request sets `thinking.display` to `"titles"` and sends the `thinking-display-titles-2026-12-01` beta header.